**`CLAUDE_CODE_GOAL_CHECKIN_MINUTES`**

Setting `CLAUDE_CODE_GOAL_CHECKIN_MINUTES` to `0` turns off goal check-ins in Claude Code. A goal check-in happens while background work keeps an active goal waiting: Claude Code asks Claude to check on that work. Each idle check-in is a new turn that reads the full context. They are capped at three per goal between your prompts.